Four jobs come before protocol development in the clinical-trial-protocol skill of anthropics/healthcare, Anthropic's GitHub repository. The user's essential details about a device or drug are gathered, a unique identifier is made so that files can be managed, the metadata is saved in JSON as a waypoint file (a saved record that subsequent steps rely on), and readiness to start developing the protocol is confirmed. All four belong to the Clinical Trial Initialization Skill.